**Q: Is the Microsoft Dataverse plugin meant only for developers? I'm on the business side.**

No. Although the Microsoft Dataverse plugin is a plugin for coding agents, its listing in the Claude plugin marketplace names two audiences. The stated aim is "making Dataverse accessible, secure, and easy to operate for both developers and business users." Business users are therefore included explicitly alongside developers. The listing presents this as a change in how people interact with enterprise data, and it says that once the agent is connected, users describe their goals in plain English.